**During a change freeze, someone still attached a workspace to a telemetry destination. Our deny statement uses the usual verb wildcards. How?**

The attach and detach actions start with `Add` and `Remove`. On Claude Platform on AWS, a policy that denies `aws-external-anthropic:Create*`, `Update*`, or `Delete*` still allows workspaces to be added to and removed from destinations.

To shut every write route under `/v1/organizations/telemetry_destinations`, name all six IAM actions in the deny:

```text
aws-external-anthropic:CreateAccountTelemetryDestination
aws-external-anthropic:UpdateAccountTelemetryDestination
aws-external-anthropic:DeleteAccountTelemetryDestination
aws-external-anthropic:TestAccountTelemetryDestination
aws-external-anthropic:AddTelemetryDestinationWorkspace
aws-external-anthropic:RemoveTelemetryDestinationWorkspace
```

The Test action is on the list because `POST /v1/organizations/telemetry_destinations/{id}/test` is one of the write routes.